**Q: Zoom Windows SDK auth times out, and when I tested joining a meeting that timed out as well. Could both be the same bug?**

They could. The Zoom plugin's Windows message loop guide says authentication timeouts in the Zoom Windows SDK are usually caused by a missing message loop, and it attributes meeting join timeouts to the same issue. A message loop retrieves Windows messages with `PeekMessage()` or `GetMessage()` and dispatches them, and the SDK relies on it to invoke callbacks such as `onAuthenticationReturn()` and `onMeetingStatusChanged()`. Check that your code processes messages while it waits after `SDKAuth` and again while it waits after `Join`.